**Block-list entries that match too little or too much (Claude Desktop on 3P)**

When blocking remote plugin MCP servers in a third-party (3P) Claude Desktop deployment, a URL pattern written without a scheme blocks nothing. An entry in an unsupported form, `serverName` for instance, gets reported and shuts out every remote plugin server. Even a valid pattern is narrow: `https://*.example.com/*` misses `example.com` itself, along with `wss://` and `http://` addresses. The supported form is an object with a required `serverUrl` pattern using `*` wildcards, placed in `deniedPluginMcpServers` (version 2.16120.0 onward).

```json
{"deniedPluginMcpServers": [{"serverUrl": "https://*.example.com/*"}]}
```